Priya runs developer tooling at a logistics company on Claude Enterprise. Before a quarterly review, she wants a script to read the baseline Claude Code configuration that the organization has stored. Until now she has relied on a copy pasted into a wiki page months ago.

The Claude API has an endpoint for this read, Get RBAC Group Default Claude Code Managed Settings:

```
GET /v1/organizations/claude_code/managed_settings/rbac_group_default
```

It retrieves the organization's default Claude Code managed settings, along with the time they last changed. The endpoint belongs to the Claude Code Managed Settings API, which is in beta and is available to Claude Enterprise organizations only. Priya's script must authenticate with an organization-level Admin API key that has the `read:claude_code_managed_settings` scope, and it must send `anthropic-beta: ce-claude-code-managed-settings-2026-10-06` on every request.